**Comparison: monday.com's agent teams for IT and HR**

On its agent-first platform, rebuilt around Claude, monday.com has mapped teams of AI agents to common workflows. Two of them, as listed in an August 2026 claude.com article, follow a process from start to finish. The IT team runs "from ticket to resolution" with three agents, and the HR team runs "from job post to hire" with four.

| Team | Agent | Jobs |
|---|---|---|
| IT | Intake & Triage Agent | Classify tickets, auto-resolve common requests, escalate with full context |
| IT | Knowledge Agent | Detect knowledge gaps, draft new knowledge-base (KB) articles |
| IT | Incident Agent | Detect incidents, open war rooms, trigger post-mortems |
| HR | Resume Screener | Score applications, surface top candidates, send rejections |
| HR | Interview Scheduler | Handle all scheduling and confirmations |
| HR | Hiring Coordinator | Keep all stakeholders updated throughout the process, so there is always a human in the loop |
| HR | Feedback Manager | Collect structured interviewer feedback automatically |

Each list includes an agent that sorts incoming items: tickets in IT, applications in HR. The IT list covers knowledge gaps and incidents with one agent each, while the HR list gives one agent the job of keeping people informed.

What every monday agent shares is how colleagues reach it. Along with access permissions and restrictions, each agent receives a name and an avatar, and it is assigned work through triggers and mentions in the monday platform. The design was intentional. Across its customer base, monday had seen many enterprises that wanted to use AI often get no further than a chat running parallel to the place where they do their work.